Every automated check on Lucía's Claude app is green, yet complaints about wrong answers are creeping up. They started around the time a new property agency began submitting listings in its own format.

This is drift, a slow loss of accuracy as real inputs change. A full eval suite, the complete set of test cases, only knows the inputs that were available when it was built. If none of its cases covers the new format, CI (continuous integration) stays green while answers get worse.

The remedy is to grade a small sample of live traffic, the real requests the app handles, every night. Lucía can pick out between 1 and 5% of it and score those answers with an LLM judge, a second model that applies a written rubric. The 1 to 5% range is a starting point to tune for her own traffic.